Grouping or filtering connector usage by `product` leaves one kind of auth activity out of what the Claude API's beta Get Connector Usage endpoint observes (`GET /v1/organizations/analytics/connectors`; Claude Enterprise plan, `read:analytics` scope). When a managed credential is provisioned for someone's use of a connector, the event is tied to a user but not to a product surface. It counts as observed auth activity when results are cut by `user_id` or `rbac_group_id`, attributed to the person who received the credential, and is ignored on `product` cuts. These events are called managed-token mint events.